An engineering manager notices that all twelve people on her team spend part of every morning on the same small chores. She wants a rule for choosing which ones to hand to an agent.

Boris Cherny, creator of Claude Code at Anthropic, gave one in the Ramp episode of Office Hours with Boris Cherny. Picture a bunch of engineers doing work: loops slice a horizontal off it. "If there's one task every engineer does every day, you can maybe take that and put it in a loop or in a routine," he said. Loops, in his terms, are for repetitive work.

His examples were code review, babysitting a PR (pull request) and addressing feedback, and he said his team has dozens of these. One of his own is a routine that runs every day to delete dead code.